CRED's roadmap, as described in Anthropic's customer story on the Indian fintech company, included implementing repository-level knowledge indexing. The indexing was meant to let the system deeply understand and use the context of complex, multi-repository environments. CRED's ultimate vision was for Claude Code, Anthropic's command line coding tool, to make coordinated changes across multiple repositories that use different programming languages.